The Roboflow plugin for Claude, which connects an AI agent to Roboflow for computer vision work, includes four agent tools, each with a name that starts with `agent_`. Its Claude marketplace listing gives them as follows:

- `agent_chat`
- `agent_conversation_get`
- `agent_conversations_list`
- `agent_workflow_publish`

Note that `agent_conversation_get` uses the singular "conversation," while `agent_conversations_list` uses the plural.